Claude Haiku 5.5 and Claude Haiku 4.5 both have thinking titles in beta on the `bedrock-runtime` endpoint of Amazon Bedrock, but on unequal terms. Titles are short status lines that a streamed Messages API response emits while Claude thinks. Haiku 5.5 is listed with no caveat. Haiku 4.5 counts among the Claude 4.6 and earlier models, which might reject the `thinking-display-titles-2026-12-01` beta header on that endpoint with a 400 error.